**Q: I've always kept my Claude prompts down to an example or two. Is it still wise to hold back?**

The Claude Cookbook recipe "Generate synthetic test data for your prompt template," published August 16, 2024, encouraged the opposite. It said that with the advent of prompt caching, there had never been a better time to add many examples to a prompt to improve Claude's performance. It also described giving examples as perhaps the best way to improve that performance.

To build them, the recipe has Claude generate realistic values for your prompt template's variables through the Claude API. You pair each test case with a golden answer, the ideal output for that input, and include the pairs in the prompt as multishot examples.